# Worked example: tracing a two-tool request on Claude Sonnet 5.5

In a Claude Cookbook example that uses the Python SDK, a user tells Claude Sonnet 5.5 (`claude-sonnet-5-5`) that they run an outdoor tech meetup in London tomorrow evening. They want to know whether to move indoors and how to open the talk. Two mock tools are available, `weather` and `news`, and the request sets `thinking={"type": "adaptive", "display": "summarized"}`.

**First response.** The stop reason was `tool_use`, and the content held four blocks of three different types:

| Position | Type | Content |
|---|---|---|
| 1 | `thinking` | London weather and outdoor tech news are unrelated, so both can be fetched at once |
| 2 | `text` | A note to the user that both checks would run now |
| 3 | `tool_use` | `weather` with `{'location': 'London'}` |
| 4 | `tool_use` | `news` with `{'topic': 'outdoor tech'}` |

Because neither lookup depended on the other, the model requested them in parallel. Application code therefore has to execute every `tool_use` block in the turn, not only the first.

**Tool output.** The weather function returned `{'temperature': 62, 'condition': 'Cloudy'}`, and the news function returned three general technology headlines.

**Second response.** After reading those results, Claude Sonnet 5.5 thought again. Thinking that follows tool results is called interleaved thinking, and on this model it needs no beta header. The reply had two blocks: a fresh `thinking` block, then a `text` block with the recommendation.

That second thinking summary shows how the model read the data. It observed that 62°F and cloudy described current conditions and was not a forecast for the following evening. The final answer carried the point through under a heading about the limits of the data, and it advised checking an hourly forecast in the morning.